To give the open chat a different name, or to remove it, a Claude Free or Claude Pro user on Android works from the top right of the conversation. That is where Claude for Android places its three-dot "⋮" menu, which lists "Rename" and "Delete." Removal takes two taps on "Delete": one in the menu and a second in the confirmation prompt that follows.